Someone who wants to hand off work by text or voice, as they would to a colleague they trust, and have it keep advancing while they are away, is describing Claude Duet. This proactive agent is in research preview. A person doesn't have to sort requests by size before sending them: small asks, larger jobs and continuing responsibilities can all be sent to Claude Duet in a single running thread.